**Q: What marketplace source values should my Claude Enterprise Plugins API tooling handle, and do any of them block writes?**

Handle four: `manual`, `github`, `gitlab` and `public_git`. A `manual` marketplace holds uploaded plugins. The other three hold plugins synchronized from a Git repository that the marketplace's owner connected, and those do restrict you. Nothing can be uploaded to a synchronized marketplace, and the Plugins API cannot delete the plugins in one. The reason is that the next synchronization would undo either change. When a plugin in a `github`, `gitlab` or `public_git` marketplace has to be updated or removed, have your tooling point the operator to the repository and make the edit there.